An IT support assistant can search the web and also run shell commands on the user's machine. In one response, the developer sees both a search request and a command request, but no search results, and suspects that search is broken.

This is expected in the Claude Messages API. Claude can call a server tool (one that runs server-side, such as web search) and a client tool (one that your code runs) in the same group of parallel tool calls. The API then returns `stop_reason: "tool_use"` without running the server tool, so that you can run the client tools first:

```json
{
  "stop_reason": "tool_use",
  "content": [
    {
      "type": "server_tool_use",
      "id": "srvtoolu_01HxbWnMRmbWyMfUtJKC45rA",
      "name": "web_search",
      "input": { "query": "example article" }
    },
    {
      "type": "tool_use",
      "id": "toolu_01PjgRJLbXrXEMZwDNYLnBqk",
      "name": "run_command",
      "input": { "command": "uname -a" }
    }
  ]
}
```

Run the command and return its result. The search completes in a later response.